**Server-side fallback: limits with async tools**

Server-side fallback on the Claude Messages API works with async tools, with limits that apply to any request holding the wait tool, a running result or a late result. When you list models in `fallbacks`, each must support async tools, or the API returns a 400 error. With the default setting, unsupported models are skipped:

```json
{ "fallbacks": "default" }
```

If skipping leaves no fallback model for the refusal's category, the refusal stands. A model that your own code falls back to on the client side also has to support async tools.